# Extended Thinking and Tools on Claude Sonnet 5.5

Extended thinking is a Claude feature that exposes the model's step-by-step reasoning ahead of its final answer. Tool use lets Claude ask an application to run a function and then read what the function returned. When the two are combined, a developer can see how Claude settles on which tool to call and how it interprets the results that come back.

## Adaptive thinking

Claude Sonnet 5.5, whose model ID is `claude-sonnet-5-5`, uses adaptive thinking. Two parameters of a Messages API request govern it. In the Anthropic Python SDK, `thinking={"type": "adaptive"}` turns it on, and `output_config={"effort": ...}` sets how hard the model thinks.

## Interleaved thinking

Reasoning is not confined to the start of a task. Claude Sonnet 5.5 may think before it makes its first tool request, and it may think again between tool calls once it has read a tool result. This pattern is called interleaved thinking, and on Claude Sonnet 5.5 it works without any beta header. The model may think at these points, but it does not always do so.

## Signed blocks and conversation history

The reasoning arrives in thinking blocks. Each one has a signature and is bound to the conversation up to that point. An application that continues the conversation, for example to deliver a tool result, therefore has to send earlier assistant content back exactly as it was received. The rule covers `thinking` blocks and `redacted_thinking` blocks alike, and it applies to every follow-up request. In Python, appending the whole turn satisfies it:

```python
full_conversation.append({"role": "assistant", "content": response.content})
```

Here `full_conversation` is the list of messages sent so far, and `response` is the message that Claude just returned.